**Q: I've been assuming the XO Medtech plugin can only write emails in my style, and that LinkedIn messages are still on me. True?**

That assumption is wrong. The `draft-in-my-voice` skill in the XO Medtech plugin for Claude drafts either an outreach email or a LinkedIn message for an XO Medtech contact. It can write a first draft or redraft an existing one.

To write in your voice, the skill uses one of your saved voice prompts. The same skill can also save a new voice prompt. So `draft-in-my-voice` has two uses: producing or reworking a message to a contact with a voice prompt you already saved, and adding another voice prompt to the ones you have.